**I thought `workspace:inference` meant plain Messages calls and nothing else. We use the OpenAI-compatible chat endpoint, so are we out?**

You're covered. When a Workload Identity Federation rule sets `oauth_scope` to `workspace:inference`, the minted token can call the inference endpoints in the rule's workspace. Those are Messages (streaming and token counting included), Models, and the OpenAI-compatible chat endpoint.

The scope is intended for workloads that only need to call Claude and never need to manage Files, Skills, or other resources. A service that sends chat requests, counts tokens and lists models fits it well. If the service later tries an endpoint outside that set, such as Files, the request returns HTTP 403.